**`request_uri`: single use, 10-minute expiry**

`request_uri` goes into the redirect that takes a customer's browser to the approval page in Linked billing, a Claude Platform OAuth beta feature. Your back end gets it by sending `auth.claude.com` a pushed authorization request, the call that passes the approval's details. It works once, and it expires after 10 minutes. For that reason, every click on the link button should trigger a new pushed authorization request.